# Worked example: counting members by built-in role with the Claude Compliance API

An administrator wants to know how many people in an organization hold each role. The List organization users endpoint of the Claude Compliance API supplies the data.

**Building the URL.** The path is `/v1/compliance/organizations/{org_uuid}/users`. Its only path parameter is `org_uuid`, the organization UUID as a string, which the administrator stores in the shell variable `ORG_UUID`.

**Setting the headers.** Two headers are listed for the endpoint: `anthropic-version`, a string, and `x-api-key`, an optional string. This call sets the version to `2026-10-21`, omits `x-api-key`, and sends the compliance API key as a Bearer token.

```bash
curl https://api.anthropic.com/v1/compliance/organizations/$ORG_UUID/users \
    -H 'anthropic-version: 2026-10-21' \
    -H "Authorization: Bearer $ANTHROPIC_COMPLIANCE_API_KEY" \
    > members.json
```

**Tallying.** Each object in the response's `data` array has an `organization_role`. The JSON tool `jq` extracts the values, and standard shell tools count them:

```bash
jq -r '.data[].organization_role' members.json | sort | uniq -c
```

**Reading the output.** The tally can have up to 11 lines, one for each possible value: `admin`, `billing`, `claude_code_user`, `developer`, `managed`, `membership_admin`, `owner`, `parent_org_admin`, `parent_org_owner`, `primary_owner` and `user`. A role that no returned member holds produces no line.

**Checking completeness.** The count covers only the members in this one response. If `has_more` in `members.json` is `true`, the administrator repeats the request with the `next_page` value as the `page` query parameter and adds those members to the tally.